**Choosing an effort level for Claude Sonnet 5: a decision guide**

The effort parameter in the Claude API sets how much intelligence Claude applies relative to the tokens it spends. Lower settings give up capability in exchange for faster responses and lower cost. Claude Sonnet 5 accepts five values, and a request that sets none runs at `high`, which is also the default on Claude Sonnet 4.6.

| Situation | Effort level |
|---|---|
| Most use cases, where token usage and intelligence should be balanced | `high` (default) |
| The hardest coding and agentic work | `xhigh` (recommended) |
| Absolute maximum capability, with no constraint on token spending | `max` |
| Cost-sensitive work that can accept less intelligence for fewer tokens | `medium` |
| Short, scoped tasks and latency-sensitive workloads that are not intelligence-sensitive | `low` |

Before picking one of the two lowest levels, consider how Claude Sonnet 5 treats them. The model follows effort settings strictly, and this is most visible at the low end. At `low` and `medium` it does what the request asked and does not extend its work further. That restraint saves time and money, but a moderately complex task run at `low` has some chance of receiving too little thought.

If answers to complex problems come back shallow, move up to `high` or `xhigh` before rewriting the prompt. When a latency requirement pins the workload to `low`, a targeted instruction is the alternative:

```text
This task involves multistep reasoning. Think carefully through the problem before responding.
```